**Retrospective: the web tool that nobody asked for**

A team built a coding helper on Claude Managed Agents (beta, header `managed-agents-2026-04-01`) through the Claude API, with the model `claude-opus-5-6`. While reading a session, the stateful resource in which an agent works, an engineer found that `web_fetch` was available to the agent although the team had never listed it.

**Cause.** The agent definition contained one tools entry, `{"type": "agent_toolset_20260401"}`. That `type` value adds the whole built-in toolset, and every tool in it starts enabled. The exception is Amazon Bedrock, which offers neither web fetch nor web search. Since the agent configuration determines which tools are available, and built-in tools are used autonomously within a session, the configuration was the place to make the change.

**Fix.** The team created the agent again with the Python SDK and switched off the one tool:

```python
agent = client.beta.agents.create(
    name="Coding Assistant",
    model="claude-opus-5-6",
    tools=[
        {
            "type": "agent_toolset_20260401",
            "configs": [
                {"name": "web_fetch", "enabled": False},
            ],
        },
    ],
)
```

This agent keeps the other seven built-in tools, `web_search` among them.

**What the team recorded about `configs`.** Each item in the array points at one built-in tool through `name`. Besides `enabled`, an item may hold `permission_policy`, which governs how calls to that tool are handled, and an optional `type` whose value repeats `name`. If the toolset also has a `default_config` object, which sets the baseline for all tools, the per-tool item overrides it for the tool that it names.